**Who can see a new Claude project on a Team or Enterprise plan?**

*If I make a project at work, can everyone in the company open it?*

That depends on the visibility setting you choose while creating it. On Team and Enterprise plans, a classic Claude project offers two choices:

- **Keep it private:** only you and the members you invite can view or use the project.
- **Share with your broader organization:** everyone in your organization can view and use the project, where administrators have enabled this.

Pick "Keep it private" when only a few colleagues you invite should work in the project. Organization-wide sharing suits a project meant for everyone, provided your administrators allow it.